**Questions and answers for agency staff moving to Claude Desktop**

*Do I need to register for a Claude account?*
No. With Claude for Government, your agency sets up Claude Desktop and your work account is your sign-in.

*Can I keep what I did in Claude for Government Web?*
You can copy your chats and projects into Claude Desktop. Two conditions apply: the desktop app must be up to date, and your work email in it must be the one you used on the web app.

*Is the import a move or a copy?*
It only copies.

*Will every project come across?*
Projects that other people shared with you do not come over.

*Where do I start it?*
Open **Settings** in Claude Desktop, go to **Import and export**, and select **Import**. Next select **Sign in to Claude for Government Web** and then **Sign in**.

*A browser tab opened. What do I do there?*
Enter the one-time code that Claude is showing and approve the request. Use your work account if you are asked to sign in, then return to Claude.

*What are the remaining steps?*
Make sure the email shown is yours, select **Fetch export**, and wait for the download. Select **Continue**, look over what will be added, and select **Import**. The dialog reports what came over, and **Done** closes it.

*What if it doesn't work?*
Retry the import. Your administrator is the person to ask if it keeps failing or if something is missing afterward.